A freight broker looks for a way to have her payments platform nudge late clients and finds none. According to the invoice-chase skill in Anthropic's small-business plugin, Airwallex has no send-reminder or notify tool on an invoice, and Airwallex's own billing skill says the same ("no API to email invoices directly"). Every Airwallex-sourced reminder therefore goes out through the owner's mail connector, or comes back as copy, with the invoice's `hosted_url` as the pay link.

That link depends on how the invoice is collected. `hosted_url` only exists when `collection_method` is `CHARGE_ON_CHECKOUT`. An `OUT_OF_BAND` invoice may have only `pdf_url`. In that case the skill tells Claude to link `pdf_url` and to tell the owner that the customer will pay by bank transfer.